**Q: We moved to a newer Claude model and kept our old prompts untouched, since they were well tested. Accuracy is flat but cost per task went up. Could the prompts be responsible?**

They could. Prompts written for an older model make a newer one over-work, so dated prompt text is a cost problem worth auditing. Anthropic's support-desk evaluation showed your pattern: prompts carried over unaudited cost noticeably more per ticket on the newer model, with no change in accuracy. The audited versions were cheaper and, in one migration, more accurate as well. An audit covers the whole prompt surface, meaning prompts, skills and tool descriptions, and the `prompt-audit` subcommand of `/claude-api` performs one. You can skip the audit when that surface is small and was audited recently.